Through three layers of functions, a Python beekeeping-log app passes a project name and a region just to build its Claude client:

```python
from anthropic import AnthropicVertex

project_id = "MY_PROJECT_ID"
region = "global"

client = AnthropicVertex(project_id=project_id, region=region)
```

This is the client for Claude Models on Google Cloud (Google managed), here using the global endpoint. The developer is migrating to Claude Models on Google Cloud (Anthropic managed), the Claude API run by Anthropic and reached through a Google Cloud project, and asks where those arguments go. They drop out of the constructor call:

```python
from anthropic import AnthropicGoogleCloud

client = AnthropicGoogleCloud()
```

`AnthropicGoogleCloud` reads the project and workspace ID from environment variables, so they aren't passed when the client is created. Those variables have to be set beforehand, as part of setting up access.